A nurse on night shifts uses her breaks to study scripture, and she keeps running into questions about particular passages that she would like to put to Claude. She wants a tool for this that comes from an organization she already knows, so she looks through the Claude marketplace for one.

The plugin that fits is Quran.ai. Its marketplace listing describes quran.ai as "the official quran.com AI study companion from Quran Foundation (quran.org)" and says to use it "for any question about the Quran." That answers both of her concerns. The listing names Quran Foundation as the organization behind the study companion and ties it to quran.com. It also sets no limit on topic within the Quran, so a question about one word and a question about a whole passage both fall inside its stated purpose.